# Decision Guide: Does the Draft Show a Common Issue?

The legal plugin in Anthropic's knowledge-work-plugins GitHub repository has a `/review-contract` skill that pairs key review elements with common issues in six areas. They are limitation of liability, indemnification, intellectual property, data protection, term and termination, and governing law and dispute resolution. The questions below restate the common issues for three of them. A "yes" matches a problem the skill lists. The skill supports legal work and does not provide legal advice.

**If the contract assigns or licenses intellectual property (IP):**
- Is the assignment broad enough to capture the customer's pre-existing IP?
- Do work-for-hire provisions reach beyond the deliverables?
- Does an unrestricted feedback clause, covering suggestions or improvements, grant a perpetual, irrevocable license?
- Is the license scope broader than the business relationship needs?

**If the contract involves data processing:**
- Is personal data processed with no Data Processing Agreement or Addendum (DPA)?
- Are sub-processors authorized on a blanket basis without notification?
- Does the breach notification timeline run longer than regulatory requirements?
- Does data move internationally with no cross-border transfer protections?
- Are the data deletion provisions inadequate?

**When reading the term and termination clauses:**
- Is the initial term long, with no termination for convenience?
- Does the agreement auto-renew with a short notice window, such as 30-day notice for an annual renewal?
- Does termination for cause lack a cure period?
- Are the transition assistance provisions inadequate?
- Do survival clauses effectively extend the agreement indefinitely?